**Q: I have my own MCP server in `claude_desktop_config.json`, and it's switched off now that my company added a server with almost the same name. I figured my local one would win. How do I get it back?**

Rename your server where it's defined. Claude Desktop v6.28899.2 (2026-11-19) changed third-party deployments so that the organization's server took priority in a name clash. When a person's MCP server from `claude_desktop_config.json` or from an extension had the same or a similar name as the organization's, the organization's server was used in Chat, Cowork and Code.

The person's server stayed off, and the app said why. The names didn't have to match exactly, since a similar name was enough. Renaming the server there brought it back.